Adding AI features to an app is the goal that defines one Claude Academy course's intended audience. Developers with that aim, working with Claude models through Google Cloud's Agent Platform, are the people it was designed for, and it expects them to be proficient in Python already. The course they should look for is "Claude on Google Cloud".